omitly-pre-send is one of the items included in Omitly, a Claude marketplace plugin of on-device PDF tools. The plugin's listing describes it as the "Last step before a PDF leaves the firm". It is meant for the point when the user is about to send, serve, produce, file, share or send for signature one or more PDFs. Those PDFs can be local or attached, and a data-subject access response is one example that the listing gives.